**How does a Shopify photo get into a Canva autofill field? Can Claude just hand over the image link?**

The link alone won't work. In the social-content-engine skill of Anthropic's small-business plugin, the Shopify reference says an autofill image field accepts only one kind of value: the asset ID that comes back from an upload. Claude is therefore told to follow three steps. It uploads the picture to Canva from the Shopify image URL, polls the upload job until it reports success, and records the asset ID that is returned. That recorded ID is what goes into the design's image field.